**After turning on the egress gateway for our self-hosted Claude Managed Agents server, I planned to allow `*.github.com` and let other downloads go direct. Will that work?**

Neither part will. Once `cma-egress`, the proxy between sandboxes and the internet, is on, sandboxes have no route to the internet except through it. The gateway in turn connects only to hosts named in the server's `egress.allowed_hostnames` setting, which takes exact public hostnames and no wildcards. In the Helm values for the server, the list looks like this:

```yaml
server:
  config:
    egress:
      allowed_hostnames:
        - api.github.com
```

Add an entry for each service your agents call, plus every host that their commands download from.